**I'm new to the Claude API on Bedrock and trying to delete one of my memory stores. How do I tell the endpoint which one I mean?**

You identify it in the URL. The beta Delete a Memory Store endpoint on Amazon Bedrock has a single path parameter, `memory_store_id`. It is a string holding the ID of the memory store to delete, and such IDs have the form `memstore_...`. The value fills the last segment of the path:

```
DELETE /anthropic/v1/memory_stores/{memory_store_id}
```

Copy the `memstore_...` value carefully. The deletion can't be undone, and no other store can take that ID afterward.